**Where `sandbox.filesystem` lists are enforced**

The `sandbox.filesystem` lists in Claude Code, such as `allowWrite` and `denyRead`, set which paths sandboxed commands can read and write. Claude Code enforces them at the OS sandbox boundary. As a result, they bind the sandboxed command and also every subprocess it starts. Tools like `kubectl`, `terraform`, and `npm` fall under the same path limits when a sandboxed command launches them.